`List`, `Delete`, `Download` and `GetMetadata` are the methods that accompany `Upload` under `client.Files`, the Claude API Go SDK's access point for the Claude Files API. Their names describe their jobs: `List` lists files, `Delete` removes a file, `Download` downloads one, and `GetMetadata` returns a file's metadata. Because the Files API is out of beta, `client.Files` is used with no beta header, an arrangement that requires Go SDK 1.65.0 or later.